Lucia trains new hires and usually runs Claude Code with its normal display. Tomorrow she pairs for an hour with a colleague who listens to the terminal through speech software. She planned to edit her settings file beforehand and change it back afterward.

No edit is needed, because Claude Code's screen-reader mode, which renders flat text without decorative borders or animations, has two per-session overrides. One is the `--ax-screen-reader` command-line flag, and the other is the `CLAUDE_AX_SCREEN_READER` environment variable.

For one session, the order of precedence is the flag first, the environment variable second, and the saved `axScreenReader` setting last. Lucia can launch Claude Code with `--ax-screen-reader` for the pairing hour. It wins over the variable and over whatever `axScreenReader` holds in her settings.